A poller that resumes exactly where its last run ended can miss remote sessions in the Compliance API, because a session may appear in the list later than its creation timestamp, positioned behind ones the poller has already seen. Overlapping windows help: reach back well before the start of the prior poll, then drop repeats using each session's `id`. Some late arrivals escape any overlap, and a request without time filters lists those. The advice applies to `created_at.gte` and `created_at.gt` on `GET /v1/compliance/apps/sessions/remote`.